**Q: The app calls it a scheduled task. What do I search for in the compliance feed when someone retags one?**

Look for `ccr_routine_tags_updated`. A Claude Code routine is the same thing that the apps call a scheduled task, and this activity in the Compliance API feed (GET `/v1/compliance/activities`) records that the tags on one were changed. The change can be a value that was set or changed for some tag keys, or a value that was removed for others.

Both names appear in the record. The activity type says "routine", while the field that identifies the routine is `scheduled_task_id`, with a value such as "trig_01HX...".

```
GET /v1/compliance/activities?activity_types[]=ccr_routine_tags_updated
```